**Correct header, still `404`: the organization may not be turned on**

When a Claude API request to update an organization-level webhook carries `anthropic-beta: webhooks-2026-10-07` and still receives `404`, the feature may not yet be active for that organization. Anthropic controls the activation and does it separately for each organization. A request from an organization that is not turned on gets the same status code as a request that omits the beta header. The feature in question is organization webhook endpoints, which is in beta and excludes organizations with HIPAA readiness enabled.